**Pinned Opus models and safety-related switches in Claude Code**

`ANTHROPIC_DEFAULT_OPUS_MODEL` and `modelOverrides` are two ways to pin an Opus model in a Claude Code session. Version 2.1.284 changed how safety-related model switches work in sessions pinned either way. On the Anthropic API, the API now picks the model to switch to for each kind of flag. The pinned model is no longer what gets used for that switch.